The owner of a small bicycle repair shop has written a script that should turn mechanics' scribbled notes into tidy customer invoices using Claude. The script is finished, but it has no credential to present when it calls the Claude API.

What the script needs is a Developer API key, a secret that lets code call Claude. It is created in the Claude Console, on the API keys page, by clicking **Create key**. The key then goes into an environment variable named `ANTHROPIC_API_KEY`:

```bash
export ANTHROPIC_API_KEY="sk-ant-..."
```

The Claude SDK and the CLI both read that variable automatically. Because the key is a secret and the Console displays it in full only once, the shop owner copies it at creation and stores it somewhere safe, such as a secrets manager.